The page for Anthropic's webinar "Best Practices: Claude for Excel and Claude for PowerPoint" carried a free trial offer for Claude Pro. The trial lasted 30 days and required a valid payment method. The offer expired April 1 and ended 30 days after redemption. Once the trial was over, the subscription renewed automatically at the then-current Claude Pro price, plus applicable taxes, until the user cancelled. Cancellation was possible anytime in account settings, and the offer was subject to the Consumer Terms of Service.